**A request rejected after reordering an assistant turn**

Code that filters or reorders content before resending an assistant turn can cause a rejection on the Claude API. This happens when the request carries thinking from before and after a model handover, and the marker between the two is absent or out of place. The API checks the surrounding thinking against that marker's location. The marker is the `fallback` block that server-side fallback, a beta feature, adds when a refused request passes to another model.